Check that you have the right encryption key before you connect it to a workspace, since there is no detaching or replacing it afterward and a different key calls for a new workspace. Anthropic also needs to be granted access to the key ahead of the attachment. In the Anthropic Terraform provider the key is declared as `anthropic_external_key`, and from the moment a workspace uses it, its `provider_config` is fixed.